General questions about a service get answered without tools. If a user asks `claude-sonnet-5-6` "how do Notion databases work?" while a Notion server is connected, the model replies directly and makes no tool call. Changing the question to "what's in my Projects database?" causes the Notion tool to be called. Supported models behave this way when Model Context Protocol servers are attached through the Messages API's MCP connector (beta).